**Does the Claude API remember my `prefix_mismatch_behavior` choice for the rest of a conversation?**

It has no such memory. The setting `thinking.block_binding.prefix_mismatch_behavior` (beta header `thinking-binding-controls-2026-08-01`) acts on the one request that carries it.

It doesn't repair anything, either. On models with preserved thinking, such as Claude Sonnet 5.6, a thinking block fails the prefix check when `system`, `tools`, or an earlier message differs from what preceded it originally. That block stays invalid on every later request that sends it, for as long as the change is in place. If turn five succeeds with `"drop_block"` and turn six resends the same blocks to Claude Sonnet 5.6 with the setting omitted, turn six gets the 400 error.